**Advisor tool definitions and the timing of a model change**

The advisor tool definition (beta) sits in `tools`, so setting its `model` to `claude-fable-5-2` or `claude-mythos-5-2` edits `tools`. Apply that change to new conversations. If a request resends earlier thinking blocks after the change, it fails the prefix check, the Claude Fable 5.2 test for mid-conversation edits, and a 400 error comes back. The exception is a request with `prefix_mismatch_behavior` set to `"drop_block"`, which needs the `thinking-binding-controls-2026-08-01` beta header and continues without the affected reasoning.